Dmitri, a startup founder, keeps a text file of long prompts that he pastes whenever he wants to size up a rival, check a claim or recap what he has learned. He would prefer short shortcuts.

The Multi-Agent Research System, the Python `research-agent` demo in the `anthropics/claude-agent-sdk-demos` repository, provides them as five slash commands, which are short instructions that begin with `/`:

- `/research <topic>` starts focused research on any topic.
- `/competitive-analysis <company>` analyzes companies or products.
- `/market-trends <industry>` researches industry trends.
- `/fact-check <claim>` verifies claims and statements.
- `/summarize` summarizes all current research findings.

The first four take an argument in place of the angle-bracketed word, while `/summarize` is shown with none. For his three habits, Dmitri uses `/competitive-analysis` on a rival, `/fact-check` on a claim and `/summarize` for the recap.